**Decision guide: does fine-tuning Claude 3 Haiku in Amazon Bedrock fit the job?**

Fine-tuning trains a custom version of a model on a company's own examples. The questions below match common needs to the benefits that Anthropic listed for Claude 3 Haiku in its July 10, 2024 announcement.

**Is the task specific to your domain?** Anthropic points to classification, interactions with custom APIs, and industry-specific data interpretation. It says that encoding company and domain knowledge lets Claude 3 Haiku excel in such business-critical areas compared to more general models.

**Could Claude 3 Haiku take the place of Sonnet or Opus in production?** Where it can, Anthropic says the deployment costs less and returns results faster. The benefit depends on that substitution being possible.

**Must outputs follow a fixed format?** According to Anthropic, the fine-tuned model can generate consistently structured, brand-aligned outputs to exact specifications, such as standardized reports or custom schemas, which supports compliance with regulatory requirements and internal protocols.

**Is your in-house AI expertise limited?** Anthropic describes the fine-tuning API as easy to use for companies of all sizes, with no need for deep technical expertise or extensive AI resources.

**Where does the training data stay?** Proprietary training data remains within the customer's AWS environment.

**Does customization affect safety?** Anthropic states that its fine-tuning technique preserves the Claude 3 model family's low risk of harmful outputs.